Captions drift out of step in a concert tour logistics dashboard: the note about hotel rates appears beside the venue lookup. The developer had collected Claude's notes into one list and the tool calls into another, then paired them by position.

The notes are progress updates (beta), which `claude-mythos-5-1` writes as `thinking` blocks between tool calls. A tool call gets at most 1 update, and Claude may skip it for any call, so the two lists can differ in length and pairing by count breaks.

Position in the `content` array is the dependable link. An update sits after any reasoning block and immediately before the `tool_use` or `server_tool_use` block that it introduces. With thinking `display: "updates"` and the beta `thinking-display-updates-2026-08-18`, the dashboard can look at the block just ahead of each tool call, use it as the caption when it is a `thinking` block with text, and otherwise leave the caption off.